An ambitious raised goal may resist proof while a previously proved goal still stands in the ledger. For that situation, `/math-proof:siege` in the math-proof plugin for Claude Code provides a way back, available at round MIN_ROUNDS and later. The judge, the sub-agent that steers the rounds, writes the proved goal again so that it becomes the most recent [GOAL] line, and concludes on it. When the run has reached its final round, the judge is told to take this path instead of letting the rounds expire.